**MCP tunnels, Claude Enterprise: we mirror images internally. Is a version number all I get per release?**

You get digests as well. Releases of MCP tunnels in Claude Enterprise are published with both versions and digests, and Anthropic's Releases reference lists them.

At install and upgrade time, Helm, cluster nodes and Docker connect over TCP 443 to `us-docker.pkg.dev` or to your own registry mirror, so your mirror is an accepted destination for those tools. Verification before an install or upgrade uses cosign, which needs TCP 443 to `us-docker.pkg.dev` and `tuf-repo-cdn.sigstore.dev`. Look up the version and digest in the Releases reference when you prepare an upgrade, and use the Migration guide for the upgrade steps.